Shift handover notes at a home nursing agency contain patient names and diagnoses, and a developer wants Claude, called through Microsoft Foundry, to condense them. Her plan lists two requests to Anthropic: one for health data and one to stop data retention.

Only the first is needed. An organization that handles protected health information (PHI) should use HIPAA readiness, one of Anthropic's data handling arrangements, and it doesn't also need legacy zero data retention (Legacy ZDR). Eligibility on Foundry takes a Business Associate Agreement (BAA) with Anthropic, the HIPAA configuration on the Azure subscription, and, for deployments hosted on Azure, a BAA with Microsoft.

The arrangement has limits. Claude Code through Microsoft Foundry isn't covered, so PHI stays out of those sessions. Other exclusions exist as well, and she should check Anthropic's list of what HIPAA readiness does not cover before sending the first handover note.